# Two Skills, Two Jobs: comps-analysis and dcf-model

The DCF command in the financial-analysis plugin of anthropics/financial-services, Anthropic's GitHub repository of financial-services agents and skills, sets out to produce an institutional-quality discounted cash flow model in which comparable company analysis informs the valuation ranges. Its five-step workflow starts by gathering company information and ends with cross-checking the valuation and delivering the output. The two middle steps, running the comps and building the DCF model, are each handed to a skill.

**comps-analysis looks outward, at peers.** It is loaded first, as `skill: "comps-analysis"`. Claude is told to use it to find 4-6 comparable public companies, to pull their revenue, EBITDA, margins and growth, and to pull their EV/Revenue, EV/EBITDA and P/E multiples (EV being enterprise value, P/E price to earnings). It finishes with a statistical summary made of the median and the 25th/75th percentiles.

**dcf-model looks at the company being valued.** It is loaded second, as `skill: "dcf-model"`, and has six tasks rather than four:

1. Gathering historical financials and market data.
2. Building revenue projections in Bear, Base and Bull cases.
3. Modeling operating expenses and free cash flow (FCF).
4. Calculating the weighted average cost of capital (WACC) with the capital asset pricing model (CAPM).
5. Discounting the cash flows and calculating terminal value.
6. Bridging to equity value and an implied share price.

The skills therefore end in different kinds of results. The comps step yields statistics about a group of companies, and the DCF step yields an equity value and a per-share figure for one company, with the peer statistics informing its assumptions.